After a successful connector token rotation, the Claude API answers with status 200 and JSON shaped like this:

```json
{
  "id": "id",
  "tunnel_token": "tunnel_token",
  "type": "tunnel_token"
}
```

The `type` field reads `"tunnel_token"`, alongside `id` and `tunnel_token`. This object, which stands for a tunnel's connector token, is named `BetaTunnelToken`, and it is the return value of the Rotate Tunnel Token endpoint, `POST /v1/tunnels/{tunnel_id}/rotate_token`. The endpoint is part of the Tunnels API research preview, which needs `anthropic-beta: mcp-tunnels-2026-06-22` and can change with no deprecation period.